The active tunnel cap for MCP tunnels on Claude Platform is 10, and it applies to the whole organization. Each tunnel is created in a single workspace (a division of the organization for a project, environment or team), but all workspaces share the same allowance. Two views are filtered to the current workspace: the **MCP tunnels** list in the Claude Console and the MCP server picker for Claude Managed Agents. Tunnels that belong to other workspaces are hidden from those views and still count toward the 10.